Retention and conflicts purposes require that a finished matter stay readable, so the ai-governance-legal plugin in Anthropic's claude-for-legal repository archives matters and never deletes them. The close date is logged in the matter's `history.md`, and the folder `matters/<slug>/` is relocated to `matters/_archived/<slug>/`. The matter-workspace skill does this through the following command, where `<slug>` identifies the matter:

```
/ai-governance-legal:matter-workspace close <slug>
```